An agent-built daily briefing, a recap of the prior week's product workshops with escalations flagged, a report on AI developments from across the web, meeting briefings for the day, and an out-of-date bio given to an agent for rewriting made up one executive's Monday morning. Anthropic's article on Slack's human-agent teams offers this routine as an example of handoffs between agents and people. The Monday it describes belonged to Slack Chief Product Officer Jaime DeLanghe.